**Q: Claude Code's Remote Control error blames `CLAUDE_CODE_USE_BEDROCK`, but that variable isn't set in my shell. Where is it coming from, and how do I fix this?**

Look at the `env` key in your Claude Code settings files. Variables listed there are applied to every session, so one can be active even though your shell doesn't have it. The general fix for "Remote Control is only available when using Claude via api.anthropic.com" is to unset the variable named in the message, such as `CLAUDE_CODE_USE_BEDROCK` or `ANTHROPIC_BASE_URL`, and then restart the session. Alternatively, launch Remote Control from a different session that talks to the Anthropic API directly.